**Per-meeting token endpoints in the Zoom Meetings API**

`meetingLocalRecordingJoinToken`, `meetingLiveStreamingJoinToken` and `meetingToken` are the operation IDs of three `GET` endpoints that return tokens for a given meeting. They appear in the Meetings inventory of the Zoom plugin for Claude (anthropics/knowledge-work-plugins). The first returns a meeting's join token for local recording, the second a join token for live streaming, and the third the meeting's token.

```
GET /meetings/{meetingId}/jointoken/local_recording   meetingLocalRecordingJoinToken
GET /meetings/{meetingId}/jointoken/live_streaming    meetingLiveStreamingJoinToken
GET /meetings/{meetingId}/token                       meetingToken
```

All three paths are relative to `https://api.zoom.us/v2`.